**A letter to a teammate taking over our workflow integration**

You're inheriting the service that drives dynamic workflows in Claude Managed Agents. The feature is in beta, behind the `managed-agents-2026-04-01` header. A workflow is a program that the session's agent writes to run many other agents and combine their results, and one execution of it is a workflow run. Four things surprised me at first.

Our code never starts a run. The agent on the session's primary thread does, and no other agent can. An agent working inside one of a run's threads has no way to start a run of its own, so you'll never meet a run inside a run. A session may start as many runs as it needs over its life.

Our code can't end a run by sending an event, either. Archiving the session can end one, but the normal route is a `user.message` asking the agent to stop its runs. Don't build a per-thread stop button: a run's thread can't be stopped by its ID, and it can't be archived while its run is open.

Some things stay out of view. We don't get the workflow's code, the tool calls the agent makes to start and manage runs, or the result that each thread hands back to the workflow. When you want the workflow itself, ask the agent for it.

Finally, the labels in our interface have known maximum lengths. The server shortens a `name` to 64 characters and a `description` to 256, for runs and for phases alike.